Firms in investment banking and private equity, in wealth and asset management, or in retail and commercial banking can find Claude use cases grouped for their own sector. Anthropic arranged them this way in its deployment guide for financial services, which it presented in the article "Deploying Claude across financial services" on May 5, 2026.